Thousands of times a day, a parking-garage kiosk assistant sends a very short question plus one rate-lookup function to a Sonnet model. With messages that small, the fixed overhead matters, and the developer wants it for each version.

The fixed part is the tool use system prompt that the Claude API adds automatically when at least one tool is provided. For `tool_choice` `auto` or `none`, it takes 285 tokens on Claude Sonnet 5.6, 286 on Sonnet 5.5, 354 on Sonnet 5, 497 on Sonnet 4.6, 496 on Sonnet 4.5 and 313 on Sonnet 4. For `any` or `tool`, it takes 474 on Sonnet 5, 589 on Sonnet 4.6, 588 on Sonnet 4.5 and 315 on Sonnet 4; Sonnet 5.6 and 5.5 have no listed count.

Sonnet 4.5 is retired except on Amazon Bedrock (bedrock-runtime), and Sonnet 4 except on Claude Models on Google Cloud (Google managed).